A startup founder is building on a library released after his assistant's training. Yesterday he pasted in its documentation and got code that used it, and today he asks whether he can leave the documentation out. Lydia Hallie's July 7, 2026 article on Claude Code indicates that he cannot count on it. A library that did not exist when a Claude model was trained isn't in its weights, the fixed numbers that hold what the model knows. Putting the docs in context lets Claude use them, but the article calls this "steering, not teaching." Prompts and context steer the prediction without adding anything to the weights. The docs influence only the request that contains them, and the underlying model does not retain the information, so they need to be in context again.